A museum's audio-guide scripting tool needs a thin HTTP wrapper, and the developer has stubbed out `sendInstruction`, `sendLookupOutput` and `sendApproval`, each with a blank where a route should go.

One route fills all three blanks. Claude Managed Agents (beta header `anthropic-beta: managed-agents-2026-04-01`) accepts user messages, custom tool results and tool confirmations at `POST /v1/sessions/$SESSION_ID/events`. Each is placed inside a top-level `events` array, and its `type` tells them apart: `user.message` for an instruction, `user.custom_tool_result` for the output of a tool that the client ran, and `user.tool_confirmation` for an answer to a paused tool call.

Two example bodies show the shared envelope:

```json
{"events": [{"type": "user.message",
  "content": [{"type": "text", "text": "Draft the script for gallery 3"}]}]}
```

```json
{"events": [{"type": "user.tool_confirmation",
  "tool_use_id": "sevt_abc123", "result": "deny"}]}
```

The three stubs can share a single POST helper and differ only in the event object that they pass to it.